A planner might want to know precisely how the current operational forecast in TrueGradient differs from the frozen baseline. That is a comparison of two forecast families inside a single experiment, and the TrueGradient Planning Analysis plugin for Claude has a skill built to make it and report the exact differences. The skill is called `truegradient-forecast-change`.